No Python in the workload's container or on its host? The claims of an Idira Secure Workload Access JWT-SVID (SPIFFE identity token) can still be checked without running a py-spiffe script there. Send a test request to the Claude API from the workload that uses Workload Identity Federation, open the Claude Console, and look up the claims on the **Authentication events** tab.